# Ask the Platform Team: Building a File Manager Screen on Claude's Files API

*"We are adding an internal screen that shows our stored files: survey data, PDFs, photos and generated charts. Which buttons can each row have?"*

Start from what the Files API does. It uploads files to Anthropic's secure storage and returns a unique `file_id`, lets Messages requests reference that ID, manages files through list, retrieve and delete, and downloads files made by skills or the code execution tool.

List fills your table, retrieve backs a details view, and delete backs a remove button. The columns can come from the file object. A sample upload response for a PDF reads:

```json
{
  "id": "file_011CNha8iCJcU1wXNR6q4V8w",
  "type": "file",
  "filename": "document.pdf",
  "mime_type": "application/pdf",
  "size_bytes": 1024000,
  "created_at": "2025-01-01T00:00:00Z",
  "downloadable": false,
  "expires_at": null
}
```

Consult the API reference for the meaning of every field.

Tie the download button to `downloadable`. In the usual code execution workflow, datasets and documents go in as uploaded inputs and outputs such as charts come out. Your chart rows can offer a download, while the survey data that produced them cannot, since uploads have `downloadable` set to `false`.

An "ask Claude about this file" button depends on the file type and the model. Photo rows can always have it, because images are supported on all current Claude models. For PDF rows, check model support in the PDF documentation, and for other file types used with the code execution tool, check that tool's documentation before enabling the button.